**Q: Our leadership is hoping the termination-review skill in the claude-for-legal repo can decide who gets let go and maybe handle the awkward talk too. Is that what it's for?**

No on both counts. The termination-review skill in Anthropic's employment-legal plugin includes a list of what it does not do, and those two tasks lead it. It does not make the termination decision; in its words, "It checks the decision." It also does not have the termination conversation, because "The manager does that." Its role is to review a planned termination before the decision is final: scanning for high-risk flags, covering severance and release, researching final-pay timing for the employee's jurisdiction, and assessing the documentation.